**Checking tool names and loading plugins mid-session**

Two host needs were met in release 0.3.301 of the TypeScript Claude Agent SDK. To check permission rules and tool settings, a host needs the public names of the built-in tools and the names those tools had earlier; the SDK began exporting them as `BUILTIN_TOOL_NAMES` and `LEGACY_TOOL_NAME_ALIASES`. To bring further plugin folders into a running session, a host uses `Query.reloadPlugins()`, which gained `addPlugins` for that purpose.